**Finding token counts for a summarization request**

*Building a per-request usage dashboard. Which field has the tokens for an on-demand compaction call?*

Look inside `usage.iterations`. Anthropic's example response for on-demand compaction (the Claude Platform beta, header `compact-2026-09-04`, that returns a conversation summary on request) reports usage for a `claude-opus-5-6` call like this:

```json
"usage": {
  "input_tokens": 0,
  "output_tokens": 0,
  "iterations": [{ "type": "compaction", "input_tokens": 144, "output_tokens": 276 }]
}
```

Both top-level counters, `usage.input_tokens` and `usage.output_tokens`, are 0 in that example. The summarization's 144 input tokens and 276 output tokens show up in the iteration entry whose `type` is `"compaction"`. A dashboard that reads only the top-level fields would record nothing for this call.